# Five mistaken beliefs about long Claude conversations

These corrections concern preserved thinking, which determines whether a model such as Claude Opus 5.5 or Claude Sonnet 5.6 can use a thinking block (earlier reasoning) that code sends back.

**"A fallback model picks up where the refusing model's reasoning stopped."** It can't. None of the permitted fallback models reads the refusing model's thinking, so the fallback answers without it. When the conversation returns to the model that was asked for, Claude reads the thinking of both.

**"A turn from another provider's model spoils Claude's earlier thinking."** That thinking stays valid. The outside turn is added at the end of the history as `text` and `tool_use` content.

**"Deleting a leaked secret from the message that holds it is enough."** Removing secrets, personal data or injected text also requires removing every thinking block after the first place the material appears, and Claude continues without that reasoning. Related to this, a file the user wouldn't expect Claude to trust is sent only in a `tool_result` block.

**"A 403 error on resume means the model is wrong."** In Claude Code and the Claude Agent SDK, a conversation from another organization can produce a 403 on any model. The remedy is a credential from the originating organization, applied after unsetting any other organization's key or token, which can override it.

**"An API key is the only way to fix that 403."** One of the organization's Developer API keys is for cases with no sign-in or federation settings. On a personal machine, sign in to that organization; in a CI job, server or similar workload, use its Workload Identity Federation settings. Without any access to the organization, start a new conversation.